Accuracy and explainability are two qualities a developer may want in the information that a Claude application returns, for instance in a tool that condenses contracts for litigation prep. Guidance aimed at exactly those two goals is available in the Claude Cookbook at https://platform.claude.com/cookbook/misc-using-citations, under the title of the Citations recipe.